How large a market is, how fast it grows, who its key players are, what share they hold and which significant events happened recently are questions that Anthropic's research-agent demo groups under the heading Current State of the Market. New technologies entering the market, their adoption curves and their disruption potential go under a separate heading, Technology Trends. Both headings belong to the framework of the `/market-trends` slash command in the claude-agent-sdk-demos repository.